**Q: I'm restoring a backup of our self-hosted Claude Managed Agents server. We paused and archived some scheduled deployments after that backup was taken. They'll stay off, right?**

Don't count on it. A restore undoes pauses and archives that were made after the backup, so schedules you had stopped can start running again. That would include the scheduled deployments of someone who left, if an administrator archived them after the backup date.

The order of steps matters. Pause the restored schedules before you start a server, so that they don't start sessions when it comes up. Then apply again any archives that the restore undid. Keep in mind that only the creator of a scheduled deployment can unpause it, so the schedules you want back will need their creators.